**Q: Claude says it doesn't have one of my connector's tools, but I can see it in `/mcp` with a label next to it. What's going on?**

If the label reads `turned off by your organization`, your organization has set that claude.ai connector tool to `blocked`. Claude Code strips blocked tools out before Claude sees them, so the tool is missing from Claude's own tool list and Claude can't call it.

You still see it because the `/mcp` list keeps showing blocked tools, with that marker, in sessions where Claude Code fetches connectors itself: terminal, VS Code, JetBrains and Agent SDK sessions.